Developers at a game studio rely on Claude Desktop with Bedrock Mantle. The finance team wants Claude in Excel, but the add-in refuses the studio's setup. Elena, the Primary Owner, doesn't want to disturb the developers.

The Claude for Microsoft 365 add-in supports neither Bedrock Mantle nor a custom Bedrock base URL in the Enterprise Admin Console connection. Elena has two options:

1. Change the connection on the Connection page under Desktop 3P. This also changes it for Claude Desktop. Members then select "Logout" and sign in again, which deletes their saved Outlook conversations and writing style.
2. Turn off "Allow sign-in from the Claude add-in" under Office Agents, deploy the add-in with its own connection, and ask members to select "Sign out".

Elena takes the second option, which leaves the Claude Desktop connection as it is.